**Finding a job by what was first asked**

Noor, a research software engineer, remembers asking Claude Code something about "migration" earlier in the week, but she can't recall what the session is called. She has also collapsed the group of finished work to keep her screen tidy, so the row is hidden.

The `n:<text>` filter in agent view fits this. Agent view is the research preview screen, opened with `claude agents`, that lists background sessions. Claude Code v2.1.287 added the filter, which finds sessions by name or by first prompt. Noor filters with:

```
n:migration
```

She doesn't need to reopen the group by hand. While any filter is active, collapsed groups expand to show their matches and the first match is selected, so pressing `Enter` opens it. The filter needs v2.1.287 or later.